**Q: Surely we can't send customers back to an approval page every hour? I heard that Linked billing access tokens are short-lived.**

They are short-lived, but hourly approvals aren't needed. Each connection in Linked billing (a Claude Platform beta) gives your app an access token for that customer, and it expires within 1 hour. A refresh token fetches new access tokens with no further action from the customer.

Getting a refresh token takes one setting and one request. Open the app's **Permissions** tab in the Claude Console and turn on **Offline access**, which allows the app to ask for `offline_access`. Then request both scopes when you send each customer to approve:

```
billing:attribution offline_access
```

Enable the setting before customers link, or each linked customer has to approve again to give you a refresh token.